How much traffic do AI assistants refer to a site? Has traffic dropped, what are the Core Web Vitals, and where do keyword rankings and backlinks stand? These four areas can be put to Claude, alongside Google Analytics 4 (GA4) and Search Console reporting, with the marketplace plugin called Windsor.ai for Web Analytics, whose listing includes each of them.